Step 2 of the clinical-trial-protocol skill, part of Anthropic's healthcare plugin in the GitHub repository anthropics/healthcare, is called Clinical Protocol Foundation. Among other things, it tells Claude how to write Section 2 of the protocol, the Introduction, at a target of about 400 lines. The Introduction has three subsections: 2.1 Study Rationale (50 lines), 2.2 Background (250 lines) and 2.3 Risk/Benefit Assessment (100 lines). The skill produces preliminary protocols only, which do not constitute FDA or IRB approval.